**The Greenhouse connector for Claude: an overview**

Greenhouse appears in the Claude marketplace as a connector built on the official Greenhouse MCP server, the component that links Claude to an entire Greenhouse recruiting workspace. According to the marketplace listing, the server offers more than 150 tools, which are named actions that Claude can use to search, analyze and update hiring data. A user asks for these things in plain language. The records in scope include candidates, applications, jobs, interviews, scorecards, offers and more.

Much of the connector's work concerns the people being recruited. Through the server, Claude can search and update candidates and track their education and employment history. It can manage tags and attachments, add notes, merge duplicates, and work with prospect pools.

A second group of capabilities concerns applications and the pipeline, meaning the stages that applications pass through. Claude can see every application by job and stage and move candidates forward. It can reject a candidate, or unreject one, with the right reason. Converting prospects and recording hires belong to this group as well.

The listing also describes a reporting and compliance area. For reporting, Claude can pull EEOC and demographic data, AI opt-out statuses and rejection details from Greenhouse. Rejections therefore appear in two places in the connector: as a pipeline action that carries a reason, and as details that can be retrieved for a report.